**Most of my users already have accounts with Anthropic. Is there a "bring your own Claude account" option so their usage in my product lands on their bill?**

That option is Linked billing, a beta feature of Claude Platform OAuth. It lets your customers cover the Claude usage inside your product through their own Claude organization. You start by registering an OAuth app for your product. Each customer then links their Claude organization to that app, and they only have to do it once. After the link exists, the payer isn't fixed: on every Claude API request you choose whether your organization or the customer's organization pays. Because Claude Platform OAuth is prerelease, it might not be suitable for production use yet.